**What does a well-written custom tool look like when the server decides permissions?**

*I review agent configs for Claude Managed Agents and want a Python reference.*

Check the name and description first. Under the `auto` policy in Claude Managed Agents (beta), the server relies on both, so the description should say what the tool changes. This one states that it adds an internal note to one ticket:

```python
agent = client.beta.agents.create(
    name="Support Agent",
    model="claude-opus-5-6",
    tools=[
        {
            "type": "custom",
            "name": "add_ticket_note",
            "description": "Add an internal note to one support ticket and return the note ID.",
            "input_schema": {
                "type": "object",
                "properties": {
                    "ticket_id": {"type": "string", "description": "The ticket ID"},
                    "note": {"type": "string", "description": "The text of the note"},
                },
                "required": ["ticket_id", "note"],
            },
            "permission_policy": {"type": "auto"},
        },
    ],
)
```

Also verify that the application acts on each call's outcome and uses the latest SDK version; otherwise denied calls can run.